**Why was the tool forced? The answer picks the fix**

If Claude Fable 5 code forced a tool merely to obtain well-formed JSON, JSON outputs do that job on Claude Fable 5.2. If it wanted a real tool call, ask for the tool by name in the `user` turn, mark it `strict: true`, and leave the choice unforced. With customer-managed encryption keys neither schema feature is available, so omit `strict` and check the input yourself. Whenever a tool call is wanted, the setting changes this way:

```text
Before: {type: "any"} or {type: "tool", ...}
After:  {type: "auto"}
```